Who supplies the tools inside an agent's sandbox depends on where that sandbox runs in Claude Managed Agents (beta). On your own infrastructure, your worker determines what is available; this is a self-hosted sandbox, and Anthropic's list of pre-installed software does not apply to it. On Anthropic-managed infrastructure, the agent gets an isolated Linux container that arrives with languages, databases and utilities ready for use, with nothing to install first. That second arrangement is the cloud sandbox, used by `cloud` environments.